**Q: I assumed that when a Zoom WebSocket throws an error, I should kick off the reconnect right inside the error handler. Is that how the Zoom plugin's example does it?**

No. In the error-handling example from the WebSocket connection reference of the Zoom plugin, a partner-built plugin in Anthropic's knowledge-work-plugins repository, the `error` handler logs the error and does nothing else:

```javascript
ws.on('error', (error) => {
  console.error('WebSocket error:', error);
  // The 'close' event will follow, handle reconnection there
});
```

The comment gives the reason: a `close` event will follow the error, so reconnection belongs in the `close` handler. That handler receives the close code and decides what to do with it. For example, it calls `scheduleReconnect()` for codes 1001 and 1006 and `refreshTokenAndReconnect()` for code 1008.